**A Claude Code plugin clashes with its own dependency over a shared folder. I figured I'd install the dependency first and then the plugin. Will that get around it?**

It won't. The error `"<plugin>" was not installed: it would share its folder with "<other>"` means two plugin ids map to the same folder on disk. When both ids come in through a single install, as with a plugin and a dependency it needs, no ordering of installs resolves the conflict.

One of the two plugins has to be renamed, and only a maintainer of the marketplace (the plugin catalog) that lists them can do that. If the plugins are listed in different marketplaces, a maintainer of either marketplace can make the fix.